When `toolSearchEnabled` is left unset in Claude Desktop on third-party (3P) deployments, the default for tool search (loading MCP tool definitions only when needed) depends on the connection. On a gateway it is on, and `false` turns it off. It is also on for Vertex AI, Bedrock and Bedrock Mantle with a base URL at Amazon's or Google's own host, and PrivateLink and Private Service Connect names count as Amazon's or Google's. With any other base URL on those three providers, and on Foundry, it is off unless the key is `true`.